**Troubleshooting: compile errors in Claude API requests written in C#**

Several request properties in Anthropic's C# SDK have stricter or differently placed types than developers expect. Match the symptom below to its fix.

*The compiler cannot find `SystemTextBlockParam`.* That class does not exist. Blocks in a system prompt are plain `TextBlockParam` objects. The `System` property is a `MessageCreateParamsSystem?`, which accepts a `string` or a `List<TextBlockParam>`.

*An array literal assigned to `System` will not convert.* The implicit conversion is defined for the concrete list type, so name it:

```csharp
System = new List<TextBlockParam> { new() { Text = longSystemPrompt } },
```

*`Effort` is rejected inside the `MessageCreateParams` initializer.* The setting is not top-level. Move it into `OutputConfig`. Once there, the enum value needs no cast, because `ApiEnum<string, Effort>` has an implicit conversion from `Effort`.

```csharp
OutputConfig = new OutputConfig { Effort = Effort.High },
```

*Tools that work for creating a message fail when counting tokens.* The two parameter classes use separate unions, meaning separate types that each wrap one of several alternatives. `MessageCreateParams.Tools` is built on `ToolUnion`, whereas `MessageCountTokensParams.Tools`, used with `client.Messages.CountTokens`, is built on `MessageCountTokensTool`. The compiler points out the difference in the cases where it matters, so treat the error as a prompt to supply the tools under the counting type.